**If I copy the recent turns unchanged after a compaction summary, Claude's earlier thinking in them is automatically still good, right?**

Copying them unchanged is required, but it is no guarantee. This concerns keep-tail compaction (beta on the Claude Messages API, header `compact-2026-09-04`, select models), where you summarize messages before a cut point and resend the later ones exactly, thinking blocks included. When you send thinking blocks back on a model with preserved thinking, the thinking in those kept turns remains valid only while the conditions for kept thinking hold. One of those conditions restricts where the cut can fall. Two positions satisfy it: between an assistant reply and the next `user` message, or at the end of a request you already made. If you don't return thinking blocks on such a model, this concern doesn't apply to you.